**No dropped thinking reported, so my history is clean, right?**

*I logged a week of Claude API responses from our agent and found zero reports of dropped thinking blocks. Can I close the preserved-thinking ticket?*

Check first whether those requests carried the beta `thinking-binding-controls-2026-08-01`. Preserved thinking means replaying Claude's earlier `thinking` blocks, which are checked against the conversation before them. The response field that reports drops is `input_transformations`, and without that beta the field is absent and drops are silent. An empty log then tells you nothing about whether your code edits history.

On the Claude API, send the name as a header:

```http
anthropic-beta: thinking-binding-controls-2026-08-01
```

Also verify that it reaches the platform. Amazon Bedrock's InvokeModel API reads it from the body's `anthropic_beta` array, and Google Cloud reads only one `anthropic-beta` header.